**File transfers for MCP servers in Claude**

File transfers let a tool on an MCP server receive a user's file from Claude or return a file to Claude. In both directions, the file's bytes stay outside the tool call and outside its result. Whether to support them is a decision that the developer makes while planning the server. One condition comes with the feature: once a server advertises file transfers, it also has to follow the limits on file transfers, in addition to Claude's tool result size and timeout limits.